`anthropic-organization-id` joined the set of Claude API response headers on February 10, 2025. Its value is an organization ID, specifically the ID of the organization associated with the API key that was used in the request. Anthropic added the header to all API responses, so it was not limited to one endpoint. Because it is a response header, client code reads it from the reply that the API sends back.